**Q: Is there a call to validate an external key from Go? If it's a POST, which params struct do I fill in?**

There is such a call, and it needs no params struct. The Anthropic Go SDK has the beta method `client.Beta.Organization.ExternalKeys.Validate`, which validates one of your organization's external keys. It sends POST /v1/organizations/external_keys/{external_key_id}/validate, and its only arguments are a `context.Context` and the external key's ID as a string.

The result is `*anthropic.BetaOrganizationExternalKeyValidateResponse` plus an error. That type differs from `*anthropic.BetaExternalKey`, which `New`, `Get` and `Update` on the same service return.

```go
// result: *anthropic.BetaOrganizationExternalKeyValidateResponse
result, err := client.Beta.Organization.ExternalKeys.Validate(ctx, externalKeyID)
```